# Server-managed settings missing from a settings snapshot

When a Claude Code settings snapshot taken with the TypeScript Agent SDK lacks server-managed settings, the reason is that the alpha `resolveSettings()` function makes no request for them. The caller has to provide the payload that comes from `/api/claude_code/settings`, and any non-restrictive keys in it are passed along without filtering. The field that receives this payload is `options.serverManagedSettings`, which stays `undefined` unless set.

```typescript
import { resolveSettings } from "@anthropic-ai/claude-agent-sdk";

// serverPayload came from /api/claude_code/settings
const { effective } = await resolveSettings({
  cwd: "/path/to/project",
  serverManagedSettings: serverPayload,
});
```